The draft-content skill, in the marketing plugin of Anthropic's GitHub repository anthropics/knowledge-work-plugins, lists seven elements for an email newsletter. First is the subject line, for which Claude is to provide 2-3 options with open-rate considerations. The others are preview text, a greeting, body sections with clear hierarchy, the text for a call-to-action button, a sign-off, and a reminder to include an unsubscribe note.